**My manager wants to know what tools like search cost us on the Claude API, apart from everything else. Can I isolate that?**

Yes, through the cost endpoint of the Usage and Cost Analytics API. Add the `cost_type` dimension:

```
GET /v1/organizations/analytics/cost
  group_by[]=cost_type
```

With that grouping, three kinds of charge come back as rows of their own. Web search appears under `web_search`, code execution under `code_execution`, and session usage under `session_usage`. Pick out the rows with the `cost_type` you care about and sum their `amount`, remembering that the field is in cents rather than dollars.